**Q: My evaluation dataset for a Claude coding prompt mixes JSON, Python and regex tasks. I have a syntax validator for each one, but how is my grader supposed to know which to run? Do I label everything by hand?**

The code grader (the program that checks the syntax of Claude's output) needs each test case to specify its expected output format. Add a `format` field next to the task:

```json
{
    "task": "Create a Python function to validate an AWS IAM username",
    "format": "python"
}
```

Hand labeling isn't required if you generate the dataset with a prompt. Add the `format` field to the example output structure in your dataset generation prompt so that it is included automatically. The grader then reads that field to choose the JSON, Python or regex validator.